**Surely throwing away history makes Claude's answers worse? I've always sent the complete transcript on every call.**

Sending everything has its own cost: response quality degrades as a conversation grows. Compaction on Claude Platform swaps older content for a concise summary, so the active context stays small. That's one benefit. The other is reach: because older context gets summarized as the conversation approaches the context window limit, long-running conversations and tasks gain a longer effective context length.

For the automatic version, use threshold compaction, a beta feature enabled in the Messages API with the `compact-2026-01-12` header and a `compact_20260112` edit. Give `max_tokens` enough room, since it also caps the summary, and a limit that is too low can leave the summary cut off or missing with no error.